`gcloud projects add-iam-policy-binding` grants your own Google account the role needed to call Claude Models on Google Cloud (Anthropic managed) during local development:

```bash
gcloud projects add-iam-policy-binding my-project-id \
  --member="user:you@example.com" \
  --role="roles/claude.user"
```

Put your project ID in place of `my-project-id` and your Google account's email address in place of `you@example.com`. The command requires permission to change the project's IAM policy. Running `gcloud config get-value project` shows which project gcloud is using.